**Is there a standard layout the model-builder plugin follows when it builds a three-statement model?**

Yes. The 3-statement-model skill, part of the model-builder agent plugin in Anthropic's GitHub repository anthropics/financial-services, ships a formula reference at `references/formulas.md`. It sets out standard structures for the balance sheet, the cash flow statement and the income statement, and notes on many lines which schedule or statement feeds them. It also lists check formulas that tie the three statements to each other and to their supporting schedules, such as the net operating loss (NOL) schedule. The file's own instruction is to use its formulas unless the user specifies otherwise.